The WebSockets troubleshooting guide in the partner-built Zoom plugin for Claude lists three common causes of disconnects and reconnect loops in Zoom WebSockets event subscriptions. One is an expired access token, with expiry typically coming after about 1 hour. Another is the single-connection limit per subscription, under which a new connection may close the previous one. The third is a client that has no heartbeat or keep-alive handling. The plugin is published in Anthropic's knowledge-work-plugins repository.